**"Could not load the default credentials"**

The error "Could not load the default credentials" in Claude Code on Google Cloud's Agent Platform (formerly Vertex AI) concerns your Google Cloud credentials, and it has two common fixes. One is to set up Application Default Credentials with the Google Cloud SDK:

```bash
gcloud auth application-default login
```

The other is to point the `GOOGLE_APPLICATION_CREDENTIALS` environment variable at the path of a service account key file.